Why is there no way to attach the server? A developer at a bicycle-parts wholesaler picked last month's support agent while starting a session in the Claude Console, hoping to connect it to the warehouse's private stock server.

The stock server is reachable through an MCP tunnel, a Claude Platform feature in research preview that routes traffic to MCP servers in a private network. The obstacle is the agent choice: the Create session dialog box for Claude Managed Agents can add MCP servers only to a new agent.

The working path begins on the Sessions page (`platform.claude.com/sessions`). In the sidebar's workspace picker, the developer selects the workspace that holds the tunnel, then clicks **Create session**. From the **Agent** dropdown menu, the choice is **Create new agent**, followed by a name in the **Name** field. The tunneled server is then added under **MCP servers**.